To specify which stretch of time a SOX 404 test covers, a user of Anthropic's Finance & Accounting plugin writes a testing period like `2024-Q4`, `2024-H2` or simply `2024`, and places it after the control area:

```
/sox itgc 2024-Q4
```

This follows the pattern `/sox <control-area> <period>`, which is the usage documented in SKILL.md for the sox-testing skill. The argument hint declared for the skill reads `<control area> [period]`.